An IT administrator at a consumer electronics firm keeps an inventory of what each add-on to Claude exposes, and the marketing team has asked for one that queries research on young consumers. He needs the exact tool names for his record. The Cafeteria connector for Claude provides five tools:

- `custom_table_offer`
- `mention_count`
- `query_cafeteria_tables`
- `request_custom_table`
- `top_entities`

Across its tools, the connector ranks what is most mentioned for a topic, analyzes named brands or topics, runs read-only ClickHouse SQL on documented Cafeteria tables, shows an offer for a custom research table and sends a request for one when the user asks. He can also note that the data tools are read-only and that a Cafeteria account is required.